**We call Claude through a cloud provider. Is turning off thinking a beta that only works on Anthropic's own API, and is it eligible for zero data retention?**

It is a stable feature, and it isn't limited to the Claude API. Turning off thinking, which has Claude answer with no up-front reasoning, is stable on the Claude API, Amazon Bedrock, Amazon Bedrock (bedrock-runtime), Claude Platform on AWS, Claude Models on Google Cloud in both the Anthropic managed and Google managed forms, and Microsoft Foundry. The same model notes hold on each: Claude Sonnet 5.5 takes `between_tools`, and Claude Haiku 5.5 and Claude Opus 5 take `disabled`, at `high` effort or lower.

The feature is eligible for zero data retention (ZDR), with restrictions that apply to Covered Models. It works through the Messages API only, since thinking is always on in Managed Agents.